The prerequisites for building ticket routing with Claude number four:

- The Anthropic SDK, installed.
- A credential for the Claude API. Workload Identity Federation is one example, suited to a service, and CLI sign-in is another, for use on your own machine.
- Access to the support ticketing system you already run, along with familiarity with it.
- A sample set of historical support tickets, used for testing.

Ticket routing here means having Claude classify customer support tickets by intent, urgency and other criteria.